A developer whose AWS credentials already sit in `~/.aws/credentials` or in environment variables has an alternative to passing an access key, a secret key and an optional session token directly. In July 2024 guidance for Claude integrations that authenticate through AWS, direct provision was one of two main methods. The other, which draws on that file or those variables, was using the default AWS credential providers.